A supervisory analyst must confirm the numbers in a chart before a note goes out. Copying long web addresses out of a Word file slows her down, and a chart with no stated origin stops her completely.

The earnings-analysis skill, in the earnings-reviewer agent plugin of Anthropic's GitHub repository anthropics/financial-services, makes citations mandatory in earnings update reports. Every figure and table must cite specific sources with clickable hyperlinks. The skill shows this pattern:

```
Source: Q3 2024 10-Q filed November 8, 2024; Company earnings release
        [Hyperlink "10-Q" to: https://www.sec.gov/cgi-bin/viewer?accession=...]
        [Hyperlink "earnings release" to: https://investor.company.com/news/q3-2024]
```

In Word, the document names appear as blue, underlined links. They are formatted hyperlinks with display text, not plain text URLs, so she can Ctrl+Click a name such as "10-Q" to open that document directly.